Fiona wants Claude Code to dig into a test that fails at random, but the investigation could take a while and she needs her terminal for other work. Until now she has opened a second window and left it sitting there.

The `--bg` flag, also written `--background`, starts the session as a background agent and returns control right away:

```bash
claude --bg "investigate the flaky test"
```

Claude Code prints the session ID and the management commands, so she can later check output with `claude logs <id>` or end the session with `claude stop <id>`. Before the session starts, Claude Code checks workspace trust for the directory. The flag can't be combined with `-p` or `--print`, so Fiona leaves those off.